While debugging, a user of a DevOps chat assistant pastes a live database password. The developer must delete it but hesitates, knowing that edits to history can invalidate Claude's earlier reasoning.

On Claude API models with preserved thinking, such as Claude Opus 5.6, safety and privacy outrank valid thinking. Take the secret out of the message where it was pasted, then search onward: any later message or summary repeating it needs the same cleanup. Personal data you must delete gets identical treatment.

The password might also sit in a compaction block, the summary that the API writes through on-demand compaction. In that case delete the block and start from a summary of your own. Finish by deleting every `thinking` and `redacted_thinking` block after the point where the password first appeared. The conversation continues without that reasoning.